A property-listing startup lets its description writer sign in under one access rule, and has just enabled that rule for a second workspace. Sign-in now fails with `401 authentication_error`.

In Workload Identity Federation, a federation rule enabled for all workspaces, or for more than one, requires the token exchange to name a workspace. A request that omits `workspace_id` is denied, and the Claude Console's authentication history shows the reason `workspace_id_required`.

The fix is to supply the `wrkspc_...` ID that the token should be scoped to:

- **Environment variable:** set `ANTHROPIC_WORKSPACE_ID` to the ID.
- **Raw request to `POST /v1/oauth/token`:** include the `workspace_id` body field.
- **`ant` CLI:** set `workspace_id` in a federation profile, then set `ANTHROPIC_PROFILE` to that profile's name.

The startup's service uses the Anthropic SDK with environment variables, so it adds `ANTHROPIC_WORKSPACE_ID` to its deployment.